An airline's crew-briefing plugin quotes an outdated baggage rule. Operations wants it switched off until the fix is ready next week, without losing its version history.

Deleting is permanent in the Claude Enterprise Plugins API, so for an organization-owned plugin, use installation settings, which control who can use it:

1. Set the organization-wide setting to `not_available` with `POST /v1/organizations/plugins/{plugin_id}/installation_settings/{target}`. Removing that setting later returns the plugin to its marketplace's default.
2. Read `GET /v1/organizations/plugins/{plugin_id}/installation_settings`, then remove each group setting it lists or set it to `not_available`. A group's setting overrides the organization-wide value for that group's members, so a skipped group setting still applies.

Send the writes one after another, never in parallel. These steps do not stop a plugin that is already in a Claude Tag Bundle from loading there.